**Some of our repos keep the marketplace file in different locations. With `acme-corp/*` in Claude Code's managed settings, do I need one entry per path?**

You don't. For a `github` owner wildcard such as `acme-corp/*` (Claude Code v2.1.223 or later) in `strictKnownMarketplaces`, leaving out `path` lets the entry match any path inside the repository. The `path` field is the marketplace file's path in the repository. This is looser than the rule for an ordinary exact entry, where `path` must be identical or absent on both sides. If you do put a `path` on the wildcard entry, the source has to use that exact value.

On the blocking side, an owner-wildcard entry in `blockedMarketplaces` with no `path` blocks all paths of the repositories it matches.